**Where tres-invoice-bill-matching sends out-of-scope requests**

The `tres-invoice-bill-matching` skill in the TRES Finance plugin for Claude Code handles matching ledger transactions to ERP invoices and bills, and it names three other skills for neighbouring tasks. Connecting or revoking the ERP itself goes to `tres-settings-management`. Explaining a transaction in narrative form goes to `tres-tx-story`. Importing a blockchain explorer link into the TRES ledger goes to `tres-explorer-tx-to-ledger`. Claude is told to redirect politely when such a request comes up.